**What a Python text-to-SQL notebook needs before its first request**

Two things must be in place before a Python notebook can ask Claude for SQL and test the answer: a way to talk to a database and a way to call the Claude API. The Claude Cookbook recipe "How to make SQL queries with Claude" covers the first with the `sqlite3` module and the second with the Anthropic Python SDK, installed by `%pip install anthropic`. It then builds the client with no arguments and keeps the model ID in one constant.

```python
import sqlite3
from anthropic import Anthropic

client = Anthropic()
MODEL_NAME = "claude-opus-5-5"
```